**I spotted `transcripts/test-setup/` in the EFS bucket policies. Could that setup check touch real transcripts next to it?**

No. In the transcripts role of an Enterprise Frontier Safeguards (EFS) customer-held Amazon S3 bucket, the setup check runs with source identity `anthropic-efs-transcripts-check`, and its S3 grants are confined to `transcripts/test-setup/*`. There it can write a probe object (`s3:PutObject`), list versions (`s3:ListBucketVersions`), and remove the probe (`s3:DeleteObject` and `s3:DeleteObjectVersion`). It has no such grants elsewhere under `transcripts/`.

The probe follows the same write rules as a real transcript. It must ask for SSE-KMS (`aws:kms`), name the stack's KMS key by ARN, and carry `If-None-Match`, so S3 refuses it if the name is already taken.